No per-platform logic is needed to pick a thinking-off type, because it varies by model and stays the same across hosts. Microsoft Foundry, Claude Platform on AWS, Amazon Bedrock and its bedrock-runtime variant, Google managed and Anthropic managed Claude Models on Google Cloud, and the Claude API all offer the feature as stable under one rule. Effort stays at or below `high`; Claude Haiku 5.5 and Claude Opus 5 take `disabled`, and Claude Sonnet 5.5 takes `between_tools`.